**DELETE and `?purge=true` in the Confluence Cloud API**

DELETE in the Confluence Cloud API is a soft delete: by default it moves content to the trash. Adding `?purge=true` makes the deletion permanent, under two conditions recorded in the confluence-api skill's endpoint reference in Anthropic's claude-tag-plugins repository. The option is admin only, and it only works on content that has already been trashed. For a page in v2, the two forms are:

```
DELETE /api/v2/pages/{id}
DELETE /api/v2/pages/{id}?purge=true
```